**Tool search, context editing and programmatic tool calling**

Tool search, context editing (in beta) and programmatic tool calling are three features that make an AI agent's requests to Claude smaller. Each one removes a different kind of content from what Claude reads:

- Tool search cuts tool definitions, the text that tells Claude what each tool does.
- Context editing cuts tool results that Claude no longer needs.
- Programmatic tool calling cuts tool results that Claude never needed to read.

Smaller requests help an agent stay within Claude's context window on a long task.